**How can I tell if the Compliance API is turned on?**

*Quick one: programmatic way to check whether the Compliance API is on for my org?*

Call the Claude API's Get Compliance Settings endpoint, `GET /v1/organizations/compliance_settings` (one of the beta organization endpoints), and read `state`. That field says whether the Compliance API is enabled for the organization. It is an object, so look at `state.type`, which is either `"enabled"` or `"disabled"`. When the Compliance API is on, that part of the response reads:

```json
{
  "state": {
    "type": "enabled"
  }
}
```

For an organization that has a parent organization, the value is inherited from the parent's configuration, or is `enabled` if the Compliance API is on for that organization by itself.